Skill triggering should be tested, according to Anthropic's AI-native SDLC playbook. A skill is a folder of instructions whose `SKILL.md` frontmatter says when it applies, and the test is to ask Claude to do the relevant task in different ways and confirm the skill loads each time. The playbook also covers upkeep: when the policy changes, the team changes the skill and has the policy owner sign off the change. Engineers then pick up the new version automatically in their next session.